The Claude Tag API is a beta part of Claude Platform, and only Claude Enterprise organizations can use it. Its beta header value is `experimental-claude-tag-2026-10-21`. One of its jobs is managing the credentials held in a Claude Tag Bundle: adding them, listing them, reading one, updating one and deleting one.